**How should example documents and their summaries be laid out in a few-shot summarization prompt for Claude?**

Use numbered XML tags. The Python multi-shot prompt in the Claude Cookbook guide "Summarization with Claude" (August 2024) introduces the examples with one line, then nests an original and a summary inside each example tag:

```python
examples = f"""Use these examples for guidance in summarizing:
<example1>
<original1>
{document1}
</original1>
<summary1>
{sample1}
</summary1>
</example1>
<example2>
<original2>
{document2}
</original2>
<summary2>
{sample2}
</summary2>
</example2>
<example3>
<original3>
{document3}
</original3>
<summary3>
{sample3}
</summary3>
</example3>
"""
```

Each `document` variable holds a full example text and each `sample` variable holds the summary written for it. The number on the inner tags matches the number on the outer tag. In the guide this block comes after the text to summarize and the output instructions.